# Code review: a "Clear history" button in a Claude Code mod

**Submitted JavaScript**, from a mod whose `ui.render` hook lists the `history` array in a pane:

```javascript
let history = []

// Inside the ui.render hook
Button({
  key: 'clear',
  label: 'Clear',
  onPress: () => {
    history = []
  },
})
```

**Comment 1: the pane won't update.** The callback empties the array and stops. To have its sites drawn again after its own data changes, a mod calls `$.ui.invalidate('ui.render')`. Add that call right after the assignment.

**Comment 2: the data lives in the wrong place.** `history` exists only as a module-level variable, which is gone as soon as the module reloads, for instance when you edit the file while developing. Variables suit values you can afford to lose, like the active tab. History is something users expect to find next time, so it belongs in `$.store`. Stored values last until the mod deletes them or no session reads or writes the store for `cleanupPeriodDays`. In an Anthropic-hosted cloud session they can be missing sooner, so always read with a default.

**Comment 3: follow the usual cycle.** Change the data, request the redraw, then save. Every callback that adds to `history` should do the same.

**Comment 4: nothing loads the list.** Writing to `$.store` doesn't refill your variable later. A `session.start` hook has to read it back for the next local session.

**Suggested revision:**

```javascript
let history = []

on('session.start', async ($, e, next) => {
  history = (await $.store.get('history')) ?? []
  return next(e)
})

// Inside the ui.render hook
Button({
  key: 'clear',
  label: 'Clear',
  onPress: async () => {
    history = []
    $.ui.invalidate('ui.render')
    await $.store.set('history', history)
  },
})
```